Wanting to give an event-planning assistant one more capability, a developer sent an update that listed only the new tool. The assistant then lost the tools it had before.

Claude Managed Agents (beta) doesn't append to lists when an agent, the versioned configuration behind the assistant, is updated. The array fields `tools`, `mcp_servers` and `skills` take the array in the request, which fully replaces the stored one. To add a tool, send the complete list: every existing entry plus the new one. Custom tools in that list need their `permission_policy` included, or it returns to `always_allow`.

The same rule gives a way to empty a field on purpose, by passing an empty array or null. In the Python SDK, this removes all skills and all tools:

```python
client.beta.agents.update(
    agent.id,
    version=agent.version,
    skills=[],
    tools=None,
)
```

An array field left out of the request, like `mcp_servers` here, is preserved.